Amara writes automated tests for an internal admin tool, and she wants a realistic fake response for the step that looks up a bot identity in Claude. Her hand-made fixture guessed at the values, and she would like it to match the real shape.

The lookup is the Claude API's Get Service Account endpoint, `GET /v1/organizations/service_accounts/{service_account_id}`, which returns a named non-human identity. An excerpt of its example response gives her values to copy:

```json
{
  "id": "svac_01SDCCSbTxrXDpWc1phhtcfK",
  "created_at": "2024-10-30T23:58:27.427722Z",
  "name": "ci-deploy-bot",
  "organization_role": "admin",
  "type": "service_account"
}
```

In that example, `type` is `"service_account"`, `organization_role` is `"admin"` and `name` is `"ci-deploy-bot"`. Timestamps are strings like `"2024-10-30T23:58:27.427722Z"`, so her date parser should handle that form. These are example values, and the full example also includes fields such as `description`, `updated_at` and `archived_at`.